"Scope by runner class" is the first check in the fictional runner-infra triage example in Anthropic's oncall-kit. It asks whether a CI problem affects all runner classes or just one. One class points at that class's image, instance type or pool config. All classes points at the scheduler or the cloud provider. The sample query is:

```
(query: {{metrics}} → runner.queue_age by class, runner.available by class)
```

Here `{{metrics}}` stands for the metrics source, a capability that the kit's generated `STACK.md` maps to the team's connected tool.